When a user wants to evaluate or improve an AI agent, tool-using workflow, multi-turn chatbot, RAG pipeline or LLM app, the DeepEval plugin in the Claude marketplace has a skill that is meant to trigger on that request. That skill supplies the DeepEval evaluation workflow, which is aimed at AI agents and LLM applications. Among the plugin's three skills, it is the one named simply `deepeval`; the other two, `deepeval-otel` and `deepeval-tracing`, deal with traces.